**Do object-valued flags in `ant` have to be strict JSON? Quoting every key in the shell is getting old.**

Strict JSON works, but `ant`, the Claude Platform CLI, doesn't demand it. Structured fields also accept a relaxed YAML-like syntax in which keys are unquoted and quotes around strings are optional. Scalar fields are simpler still, since each maps directly to a flag.

This command creates a session, a beta resource, and uses both kinds:

```bash
ant beta:sessions create \
  --agent '{type: agent, id: agent_011CYm1BLqPXpQRk5khsSXrs, version: 1}' \
  --environment-id env_01595EKxaaTTGwwY3kyXdtbs \
  --title "CLI docs test session"
```

`--agent` carries an object in the relaxed syntax, while `--environment-id` and `--title` are plain scalar values.